`tool_use` and `schema_enforcement_failed` call for opposite handling of tools. Each is a value of `stop_reason`, the Claude API response field that gives the reason generation ended. On `tool_use`, Claude wants to call a tool, so the application executes it and continues the conversation. On `schema_enforcement_failed`, the output never matched the schema the developer supplied, so the application discards that output and runs no tools.